A form needs filling on a particular site, a live page needs changing, a proven process needs running again from a saved skill or shortcut, or some information is only reachable after signing in. These jobs are specific and well defined, and several depend on the user's own access. The tool that fits them is Claude in Chrome, the browser extension that paid plan users run in Chrome, where Claude clicks, navigates and types with the user's permissions.